Lena, an HR coordinator, finds a broken cell in a staffing plan. Somebody removed whatever the formula pointed to, and she has no idea what number belongs there.

Claude for Excel, a sidebar offered on all paid plans that reads the whole workbook, can investigate both the cause and the missing value. Claude Academy's HR headcount planning tutorial shows the approach with a prompt that names the error, the cell and the tab:

```
There's a #REF! error in cell E15 on the Headcount tab. What's causing it and can you fix it?
```

In that tutorial, the #REF! error was cascading through the model. Claude traced it to a deleted cell reference, then analyzed the pattern in nearby cells to work out what the value should be. Lena can send the same kind of request with her own cell address and tab name.